**Excel-2007-era functions in Anthropic's xlsx skill**

`SUMIFS`, `INDEX`, `MATCH`, `IFERROR` and `SUMPRODUCT` are the kind of functions that Anthropic's xlsx skill (`skills/xlsx/SKILL.md` in the anthropics/skills GitHub repository) tells Claude to prefer when writing spreadsheet formulas. They date from the Excel 2007 era and need no prefix. The preference comes from how the skill checks its work: it recalculates workbooks with LibreOffice, which implements fewer functions than Excel does. Any formula that LibreOffice cannot evaluate stays without a value until someone opens the file in Excel.